**I'm new to this and got a 503 while attaching our Google Cloud Storage bucket to a workspace. There's no error code in the details. Did I misconfigure the bucket?**

That response says only that Anthropic couldn't run its check. With customer-owned storage in Enterprise Frontier Safeguards (beta), two Admin API requests can return a 503 error with no `error.details.error_code`: the request that activates an External Storage, which is Anthropic's record of your bucket, and the request that attaches the bucket to a workspace. The meaning is the same for both.

Give it a few minutes and send the request again. If the 503 keeps coming back, contact your Anthropic account team.